**Finding cache-write tokens and web tool counts for a thread**

Web tool counts and prompt cache writes for a Managed Agents session thread (Claude API beta) are reported in the Archive Session Thread response. In the example, `web_search_requests` is 3 and `web_fetch_requests` is 0, and both are fields of `usage.server_tool_use`, which is missing until server-tool tracking is available for that thread. Tokens spent creating prompt cache entries are split by cache TTL into `ephemeral_5m_input_tokens` and `ephemeral_1h_input_tokens`, the two fields of `usage.cache_creation`.